What happens to an MCP tool call that runs too long on a self-hosted Claude Managed Agents server? The server gives the call up once it passes a configured running time, which is four minutes unless the operator has changed it. That duration, written `4m`, is the default of `limits.mcp_call_timeout`, and the same setting goes by `CMA_LIMITS__MCP_CALL_TIMEOUT` as an environment variable.